# How to set up a Cowork session that uses a folder and a web portal

Cowork, a workspace in the Claude Desktop app, can read local files and fill web forms in the same task. These steps prepare it for onboarding vendors through a procurement portal.

1. **Get the app.** Download Claude Desktop and start a Cowork session.
2. **Choose the folder.** In the chat bar, select **Work in a folder** and pick the folder that holds the relevant files. For vendor onboarding, that means the vendor tracker, the contract templates and the vendor details.
3. **Install Claude in Chrome.** Cowork relies on Claude in Chrome for browser work such as filling portal forms.
4. **Turn on the connector.** Enable the Claude in Chrome connector under **Settings > Connectors**.
5. **Select it for the session.** Pick Claude in Chrome from the **Connectors** menu in your Cowork session.
6. **Sign in to the portal.** Claude works within your authenticated browser session, so log into the procurement portal before the task begins.
7. **Send the prompt.** List what each vendor needs, such as contracts from your templates, a completed onboarding form and an entry in the tracker.

## What happens next

Claude may respond to the first prompt with questions about how to handle the batch. It then builds a plan, which you can review in the sidebar. Answer the questions and read through the plan, since settling these points at the front helps Claude run the task end-to-end with fewer interruptions.